The `text/plain` content type lets files that already consist of plain text be uploaded for use as Claude API documents. Examples are .csv files and .md files. The content type is set explicitly to `text/plain` at upload. This option differs from the handling of formats such as .docx and .xlsx, which the `document` block doesn't support and which have to be converted to plain text.